**We switched on context editing expecting a smaller bill, and it went up. Did we misconfigure something?**

Not necessarily. Context editing, which clears tokens from the prompt once it passes a trigger size, lowered cost in neither of Anthropic's two Claude Sonnet 5 triage jobs, measured on August 19, 2026. On the 20-issue job it cleared at least 2,000 tokens once the prompt passed 20,000, and the run cost 73% more. On the long job it cleared at least 40,000 tokens once the prompt passed 50,000, and the run cost 4% more, which falls under the 10% that Anthropic counts as no change. Both configurations kept the three most recent tool uses. The baseline in each case was the same job with prompt caching and input trimming on and no context lever.